**Autocomplete offers me both `anthropic_beta_memory_store` and `anthropic_beta_bedrock_memory_store`. Is one an old alias of the other?**

No, they are separate types for separate targets. Anthropic's Terraform provider, which is in beta, names memory resources differently depending on where the agents run:

| Object | Managed Agents | Managed Agents on Amazon Bedrock |
| --- | --- | --- |
| Memory store | `anthropic_beta_memory_store` | `anthropic_beta_bedrock_memory_store` |
| Memory | `anthropic_beta_memory` | `anthropic_beta_bedrock_memory` |
| Agent | `anthropic_beta_agent` | `anthropic_beta_bedrock_agent` |

Pick the column that matches your provider block. When it sets `platform = "bedrock"`, use only the Amazon Bedrock types for the agent, the memory store and the memories alike. Take each type's arguments from its own page on the Terraform Registry.